**Starting your own media and sending chat**

An app that wants to be heard, be seen, show its screen or post a message through the Zoom Video SDK for Linux calls a method on the matching helper, an object dedicated to one feature. Turning on your audio is `getAudioHelper()->startAudio()`, and turning on your video is `getVideoHelper()->startVideo()`. Sharing your screen goes through `getShareHelper()->startShare()`, while sending chat goes through `getChatHelper()->sendChatToAll()`.

```cpp
IZoomVideoSDKVideoHelper* video = sdk->getVideoHelper();
video->startVideo();

IZoomVideoSDKChatHelper* chat = sdk->getChatHelper();
chat->sendChatToAll("Hello!");
```